**When does reading a claude.ai artifact link prompt you in Claude Code?**

The session's network access decides it. With access off, each artifact triggers one prompt, and with access on, no artifact prompt is shown. For questions that only you can answer, an auto-mode yes is not accepted. These rules match the Artifact tool's read, and Claude Code 2.1.286, released September 30, 2026, applied them to artifact links read through WebFetch.